Right after a file reaches the Claude Files API, a Python program usually wants answers: what identifier to reference it by in messages, how large it is, and whether it will expire. The upload's return value holds all three when using Anthropic SDK 0.124.0 or later without a beta header.

```python
import anthropic
from pathlib import Path

client = anthropic.Anthropic()
result = client.files.upload(file=Path("invoice.pdf"))
print(f"File ID: {result.id}")
print(f"Size: {result.size_bytes} bytes")
print(f"Expires at: {result.expires_at}")
```

The `file_id` comes from `id`, the byte count from `size_bytes`, and the expiry from `expires_at`, which is `None` here because this upload set no expiry.